**Q: I saw a Code with Claude session listed about teaching agents to learn from your team. How is the agent in it supposed to get better every day?**

According to the Code with Claude session page on claude.com, the agent improves itself daily by treating its instructions as code. Those instructions are edited, reviewed and merged like any PR. A PR, or pull request, is a proposed change that gets reviewed before it is merged into shared code. In the approach the session describes, a change to the agent's instructions follows the same path that a code change would: an edit, then a review, then a merge. The page also offers a recording of the session to watch.